**Handover note: Kubernetes upgrade of self-hosted Claude Managed Agents, second half of the window**

You are taking over the move to release 0.20.0. Sessions have finished, the dispatcher and servers are scaled to zero, and the encrypted database backup completed without errors. What remains is starting the new release. Our database holds about 40 GB, we use autoscaling, and we connect through `kubectl port-forward`.

**First, inspect the database.** Query `pg_stat_activity` and make sure that it lists no long-running query and no long-running transaction. Either can block the migration, the irreversible schema change that the new release applies before starting the server.

**Second, upgrade the server chart.** Work from the new archive's top directory, where `cma-server-values.yaml` has been copied. The usual command is:

```bash
helm upgrade cma-server kubernetes/server/chart --namespace cma-server -f cma-server-values.yaml --wait
```

Our setup calls for two adjustments:

- The database is well past a few gigabytes, so add `--timeout 30m`, which makes Helm wait for the migration.
- Under autoscaling, the usual command leaves stopped servers stopped. Follow the two steps for autoscaled servers to start them.

**Third, upgrade the sandbox chart.** Hold off on `kubernetes/chart` until the server chart's command has succeeded. This upgrade restarts the dispatcher, the component that manages sandboxes. We run a single environment on a cluster outside GKE, so one command does it:

```bash
helm upgrade cma kubernetes/chart --namespace cma -f cma-values.yaml --wait
```

**Fourth, reconnect.** Restart the `kubectl port-forward` command, then start a session and have the agent run a command before you tell client owners to resume.

Argo CD's automated sync is off. Keep it off until everything is running and its source matches what you deployed.